**Q: We want our Claude Managed Agents session's output graded against our own criteria from the very beginning. Where do those criteria go, and can I send one set per deliverable?**

Put them in a `user.define_outcome` event inside the `initial_events` array on `sessions.create`. That array seeds a session with events at creation, so the outcome event can sit alongside the opening `user.message`. Two rules apply: the event must include a rubric, and only one `user.define_outcome` is allowed per create, which rules out one per deliverable in that call. Validation of `initial_events` is all-or-nothing, so a failing event means no session is created. Use the `managed-agents-2026-04-01` beta header and, in Python, `anthropic>=0.118.0`.